**A colleague pasted `whe_9d5c1f7e...` from our webhook logs and called it the session ID. Our other session IDs don't look like that. Is it some new format?**

No, that value identifies the webhook event, not the session. In a Claude Managed Agents webhook payload, the top-level `id` is the event ID and carries the prefix `whe_`. The session's ID is one level down, in `data.session_id`, and looks like `session_01XYZ...`.

The two have separate jobs. The `whe_` value stays the same on every retry of an event, so it is what you deduplicate on. The `session_` value is what you pass when fetching the session, for example `client.beta.sessions.retrieve(data.session_id)` in the Python SDK. Check the same log entry's `data.session_id` to find the session your colleague meant.